Amazon Bedrock (bedrock-runtime) makes adaptive thinking available through the Messages API. With this feature Claude decides on every request whether to think and for how long. It works there on Claude Fable 5.2, Mythos 5.2, Fable 5.1, Mythos 5.1, Fable 5, Opus 5.6, Opus 5.5, Opus 5, Opus 4.8, Opus 4.7, Opus 4.6, Sonnet 5.6, Sonnet 5.5, Sonnet 5, Sonnet 4.6, and Haiku 5.5.